**Two places for system instructions: how do they relate?**

*Claude Managed Agents has a `system` field on the agent and also a `system.message` event. If I use both, does the later one win and wipe the first?*

Nothing is wiped. The `system` field on the agent definition sets the top-level system prompt, and that prompt stays fixed for the whole lifetime of the session. A `system.message` event adds to it: the privileged system-level context you send is appended to the session's system context as a `role: "system"` turn, and the original prompt is not replaced.

The appended content applies to the accompanying turn and all later turns. The event is model-gated on the agent's primary model; Claude Sonnet 5, for example, does not support it.